A performance metric re-derived under different assumptions is a number that no system will stand behind, since the figures in an alternative-investments brief are the ones the platform itself computed. For that reason, if an advisor asks Claude "what will NAV be next quarter" or "Recalculate IRR assuming a higher exit multiple", Claude is to state plainly that such net asset value or internal rate of return calculations are out of scope, then offer what the record does show. The rule, "No recalculated or hypothetical performance", belongs to the alts-brief skill of Anthropic's Claude for Financial Advisors plugin.